**No calendar connected. What happens with scheduling emails?**

Claude asks the other person for their availability. The inbox-manager skill in Anthropic's Small Business plugin forbids inventing slots in that case, because a time that turns out to be taken costs a second exchange and an apology. With a calendar connected, Claude is to propose real times from the live calendar, as in the skill's example:

```
Hi Dana,
Thursday morning or Friday after 1 both work on my end. Which is easier?
Thanks, Ray
```